**Example: allowing two Claude workspaces on one AWS KMS key**

Two workspaces using the same Anthropic customer-managed encryption key (CMEK) in AWS KMS means two compartment IDs in the policy, alongside the Anthropic organization ID. Any workspace beyond those two can't use the key. With placeholders standing in for the real values, the JSON reads:

```json
"Condition": {
  "StringEquals": {
    "kms:EncryptionContext:anthropic:org_uuid": ["<ORGANIZATION_UUID>"]
  },
  "StringEqualsIfExists": {
    "kms:EncryptionContext:anthropic:compartment_uuid": ["<COMPARTMENT_UUID_1>", "<COMPARTMENT_UUID_2>"]
  }
}
```

This is the `Condition` block of the `AllowAnthropicCMEKCrypto` statement.